**We switched our Claude Managed Agents cloud environment to `limited` networking. Does that add any validation to the web tools' allowlists?**

It does. In a cloud environment with `limited` networking, session create and session update compare the web tools' `allowed_domains` with the environment's `allowed_hosts`. If an enabled `web_search` or `web_fetch` tool has an entry that isn't within `allowed_hosts`, creating the session fails with a 400 error, and so does an update that adds such an entry. Add the host to `allowed_hosts` or drop it from `allowed_domains`.

Mind the matching: an `allowed_hosts` entry is one exact host unless it starts with `*.`. The tool entry `docs.example.com` fits `["*.example.com"]` but not `["example.com"]`. Self-hosted environments and `unrestricted` networking do not limit these tools.